After a `503`, an administrator deleting an RBAC Group's Claude Code managed settings does not yet know whether the settings still exist. Retrying the `DELETE` is safe in the Claude Code Managed Settings API (beta, Claude Enterprise organizations only), and the retry's response can settle the question. One response confirms that the settings no longer exist even though it is an error: HTTP `404` carrying the code `rbac_group_managed_settings_not_found`.